The beta flag `mcp-client-2025-11-20` switches on the Claude API's MCP connector, which lets Claude call tools on a remote MCP server. Requests carrying it go through the beta namespace, `client.beta.messages.create(...)`. Python passes the flag in `betas`, as shown below. Go uses the typed constant `anthropic.AnthropicBetaMCPClient2025_11_20`, and the earlier `...2025_04_04` constant is deprecated.

```python
client.beta.messages.create(
    model="claude-opus-5-6", max_tokens=1024,
    betas=["mcp-client-2025-11-20"],
    mcp_servers=[{"type": "url", "url": "https://example/sse", "name": "example-mcp"}],
    tools=[{"type": "mcp_toolset", "mcp_server_name": "example-mcp"}],
    messages=[...],
)
```